"Confirm Event/State Handling" is step 4 of the Meeting SDK Windows runbook in the Zoom plugin, a partner-built Claude plugin in Anthropic's `knowledge-work-plugins` repository. It gives three instructions for a Zoom Meeting SDK app. Meeting and session state changes are correlated with participant identity and role. Reconnect and waiting-room transitions are handled explicitly. Callback, promise and event handlers are kept idempotent, meaning that running one again has no additional effect, to avoid duplicate actions.